`predecessor_missing` is a break in the chain check of preserved thinking on the Claude API, where each thinking block's `signature` records the previous thinking block. One way to trigger it is to filter out thinking blocks when a conversation changes models. The switch itself is not an edit, but the harness's stripping is. Thinking should therefore never be stripped on a model switch: the API's model check already drops a block that the current model cannot read, without rejecting the request.